One question to a bug-triage bot produces two separate blocks of agent work in its timeline, with a gap between them. The developer, who built it on Claude Managed Agents with a custom tool called `list_issues`, wonders whether the agent crashed and restarted.

This is how OpenTelemetry tracing shows a custom tool, one that the application runs itself. When the model asks for `list_issues`, the current `anthropic.session.turn` span, which covers one agent turn, ends with the stop reason `requires_action`. The Anthropic SDK's session tool runner then runs the tool, which SDK tracing records as `anthropic.custom_tool_use list_issues`. The runner sends the result by calling `sessions.events.send`, and that request starts a new `anthropic.session.turn` span.

She confirms the sequence by checking the first turn's stop reason and looking for the custom tool span between the two turns.